**Q: My Claude requests are 99% the same. I only change a date near the top of the prompt, above my cache marker. Why do I never get a cache hit?**

Nearly the same isn't enough. A cache breakpoint, the block you tag with `"cache_control": {"type": "ephemeral"}`, caches the work for everything up to that point in the request. A follow-up request uses that cache only when its content up to and including the breakpoint is identical. Your changing date sits inside that stretch, so the requests never match.

Move the date so it comes after the breakpoint, and keep only stable content before it. The block carrying the breakpoint counts as part of the comparison too, so putting the date in that block would cause the same misses.